Tracking activity for particular assets from balance differences is called balance rollup, or balance diff, in TRES Finance. The assets are chosen through `assetIdentifiers`: a chain's native asset is written as `"native"`, and tokens are given by contract address. An `interval` such as `DAILY` accompanies the list. Both values go inside the `balanceRollupSettings` argument of `setPlatformSettings`, the platform settings mutation in the TRES MCP GraphQL API:

```graphql
balanceRollupSettings: { assetIdentifiers: ["native"], interval: DAILY }
```